A real estate agent expects to host dozens of property pages and wonders whether she can fix, copy and clear them out from her Claude chat once they pile up. Docfarm, the Claude marketplace plugin she is considering for hosting, lists tools (named operations the plugin provides) for editing and managing documents. On the editing side are `get_doc_html`, `patch_doc` and `patch_doc_batch`. On the management side are `list_docs`, `rename_doc`, `duplicate_doc`, `delete_doc` and `update_doc_settings`. Going by the names, `duplicate_doc` matches her wish to copy a page, `delete_doc` matches clearing one out, and `list_docs` matches seeing what she has. Docfarm's listing says that editing inside Claude pushes live updates instantly.